Tiers 0 through 4 rank the causes of a preserved-thinking break, the case where a Claude API request replays a `thinking` block after the system prompt, tools or earlier messages changed (on Claude Fable 5.2, Claude Haiku 5.5 and the other preserved-thinking models). The dividing line falls after tier 2. Tiers 0-2 are one-time fixes: once they are applied, the harness stops breaking. Tiers 3-4 come back in every conversation that reaches them, so measure them before deciding what to do. A tier belongs to the cause, not to a single conversation.